Amazon Q in Connect uses Claude to serve end-customers, the people seeking support from a business, in four ways described in Anthropic's case study. The Amazon Connect assistant offers instant, conversational self-service across multiple channels. Natural language understanding helps it disambiguate complex customer issues. Responses and recommendations are personalized to the customer's history and context, and a seamless handoff to a human agent is available when needed.